A game studio runs three copies of Claude Code's self-hosted Agent Proxy, the HTTPS proxy that its runners and sessions connect to. Its build tools call the Claude API from inside sessions with keys from two Claude Console organizations that the studio owns, and those calls return 403. Mei, the platform engineer, wants both to work.

The setting for this is `SELF_HOSTED_AGENT_PROXY_EXTRA_ALLOWED_ORG_IDS`, a comma-separated list of other organizations whose API keys programs in sessions can use. Each entry is a full organization ID (UUID):

```
SELF_HOSTED_AGENT_PROXY_EXTRA_ALLOWED_ORG_IDS=<first-org-uuid>,<second-org-uuid>
```

Mei sets it on all three copies, then restarts the proxy. When a contractor asks to have his organization added, she declines: every session behind the proxy can send data to a listed organization, so the list should hold only organizations the studio controls. Some calls with a listed key can still fail.